Lena's marketplace keeps records of its end users through Anthropic's API, using the beta interface in Ruby. She wants to list only the users in a certain enforcement state, and so far she has fetched everyone and filtered them herself.

The beta user profiles resource in Anthropic Ruby SDK 2.18.0, released on 2026-12-07, added a filter on enforcement status when listing, which replaces her workaround. It also gained `programs`, `enforcement_status`, `enforcement_actions`, and eligibility list methods to list, retrieve and download.

Lena should know about one behavior change before upgrading. The beta resource stopped sending a beta value by default, and its fields became the same as those of the generally available resource, plus `policy_attestations`. It kept the enrollment URL method, so that method remained available to her code.